**Q: Asked Claude about something in the news and the answer was muddled. Why?**

In some subject areas, Claude might not have been trained on the most up-to-date information, so prompts about current events can confuse it. This is one example of "hallucinating," the term for Claude occasionally giving incorrect or misleading responses while trying to be helpful. An answer about recent happenings may read smoothly and still be very mistaken. Avoid relying on Claude as your only source for such a topic, and if the reply draws on web search results, open the sources Claude cites to see the original context.